A QA automation tool asks Claude, in its prompt, to visit only the company's staging site. The developer wants that limit enforced in code.

The browser toolset in the Anthropic Python and TypeScript SDKs (beta) accepts a URL policy, a function you write yourself. Pass it when constructing your driver, here `MyBrowser`, a subclass of `BetaAbstractBrowserToolset20260801` that wraps your browser `backend`:

```python
browser = MyBrowser(backend, url_policy=url_policy)
```

```typescript
const browser = new MyBrowser(backend, { urlPolicy });
```

The option is `url_policy` in Python and `urlPolicy` in TypeScript. The SDK invokes the function ahead of your `navigate` method with two arguments: the call's context, typed `BetaURLContext`, and the URL exactly as Claude wrote it. Returning nothing lets the navigation proceed, and raising `ToolError` stops it. The QA developer puts the staging host check in that function and is responsible for its production readiness.